How can an automated job learn the latest version of Anthropic's Go SDK, or of the `ant` command-line tool, without a person reading a table? Anthropic makes the latest versions of its CLI and Claude API client SDKs available as JSON. A job that tracks the Python, Java, or any other client SDK can read the same data by fetching `https://platform.claude.com/docs/sdk-versions.json`.